Claude fine-tuning has a single home at present: Amazon Bedrock. Fine-tuning here means training Claude on a custom dataset, such as legal documents paired with corrected summaries, so that the model adapts to one use case. No other platform currently offers it. AWS published a launch blog with further details at https://aws.amazon.com/blogs/machine-learning/fine-tune-anthropics-claude-3-haiku-in-amazon-bedrock-to-boost-model-accuracy-and-quality/, and that post is the place to read more.